**GKE before 1.36.3-gke.1767000: order of upgrade and move**

GKE versions earlier than 1.36.3-gke.1767000 serve the Agent Sandbox add-on's `v1alpha1` API. If a cluster on such a version needs both a self-hosted Claude Managed Agents release upgrade and the move of its sandboxes to `v1beta1`, the release upgrade comes first. Finish it completely, and begin the move only once you're sure that you'll keep the new release.